A bookkeeper at a small crypto payments startup needs a list of the outside wallets her company has transacted with, laid out so that it can be loaded back into her accounting system without rearranging columns.

The `tres-export-3rd-party-contacts` skill, part of the TRES Finance plugin for Claude Code, handles this. It collects external addresses that have not yet been named in a TRES Finance environment and writes them to an XLSX workbook. The tab called "Contacts" matches the TRES contacts import template exactly and has three columns:

- Contact Name
- Contact Address
- Contact Tag

Since the layout is the template's own, the sheet is import-ready. The bookkeeper fills in names and tags on that tab and then imports it back into TRES. Network labels and activity figures are kept on a separate tab, "Address details".